**Can I still chain `(new MessageParam())->withContent(...)` in the Claude PHP SDK?**

*I like the fluent style, and some older code of ours rebuilds messages with `fromArray()` as well.*

Neither works on `MessageParam` once you use the PHP SDK for Claude API version `2026-10-21`. Both `(new MessageParam())->withContent()` and `MessageParam::fromArray()` throw "Call to undefined method". The methods now belong to the class for each role: `UserMessageParam`, `AssistantMessageParam`, and `SystemMessageParam`, all in `Anthropic\Messages`. Choose the class that matches the message and call the method there. That class sets `role` itself, so the chain needs no step for it:

```php
$message = (new UserMessageParam())->withContent('Hello, Claude');
```